Who used Claude Code, where, and with what result can all be read from one usage record. The user or API key is in `actor`, and the owning organization is in `organization_id`. Account type appears in `customer_type` and the optional `subscription_type`. The day and setting are covered by `date`, `terminal_type` and `is_remote`. Productivity counts are in `core_metrics`, tokens and cost per model in `model_breakdown`, and accepted or rejected tool proposals in `tool_actions`. These records fill the `data` array of the Claude API's beta Claude Code Usage Report, `GET /v1/organizations/usage_report/claude_code`.